**Q: The latest Claude Security review on my pull request didn't mention an issue it raised before. That means the old finding no longer counts, correct?**

Not necessarily. In Claude Security pull request reviews in GitHub Actions, a finding that an earlier run posted as a comment can keep counting, at the severity it had then, in a later run that neither reports it again nor finds it fixed. The carry-over ends when the commented lines change and their code leaves the diff. A separate rule covers existing code: when the review's AI agents judge a flaw to be older than the pull request, that flaw does not fail the job by itself.